**We already set `managedMcpServers` for Claude Desktop. Since the name is identical, I can paste the same value into our Claude Code managed settings, can't I?**

Don't copy it in either direction. The two settings share a name but not a format. Claude Desktop's `managedMcpServers` is an array, and its entries have a different shape. In Claude Code (v2.1.259 or later), the setting provides remote MCP servers to every user and takes an object keyed by server name:

```json
{
  "managedMcpServers": {
    "search": {
      "type": "http",
      "url": "https://search.example.com/mcp"
    }
  }
}
```

Given the array form, Claude Code loads nothing from it and records a notice instead. Rewrite your servers in the object form, each entry shaped like an HTTP or SSE server in a project `.mcp.json`.